A computer science student, Tomás, has pasted snippets from the Rust version of the Model Context Protocol (MCP) "Build an MCP client" tutorial into one file. He wonders whether he must reorder them before compiling.

Rust does not require the items in `src/main.rs` to appear in a particular order, but each one must be in the correct scope:

* `new`, `validate_tool_output`, `connect_to_server`, `process_query`, `request_model`, `chat_loop` and `cleanup` are methods inside the single `impl MCPClient` block, which closes after `cleanup`.
* `user` and `assistant` are methods inside `impl Message`.
* `block_type`, `main` and `convert_tools` are free functions outside both blocks.

Tomás should therefore check his braces rather than shuffle code. He can compare his file with the complete `src/main.rs` in the `mcp-client-rust` folder of the `modelcontextprotocol/quickstart-resources` repository, then run:

```bash
cargo fmt --check
cargo check
```